**Why a personal Claude account on a work email can close**

Suppose an employee has two personal Claude accounts: a Pro plan under a work address and a Free plan under a Gmail address. After the company's Claude Enterprise admin acts, the work-address account is scheduled to close while the Gmail account carries on untouched. The same closure applies to Free, Max, and Ultra accounts on the company's verified email domain, and Yahoo or other personal addresses stay outside it. This admin-initiated process is called domain claiming.